Budgeting a week to build a new pipeline, a developer at a print-on-demand shop wants the log system to record each time a colleague signs off on a recommended setting or accepts its risk. The pipeline may already exist.

Those sign-offs are Security posture activities, with type `org_security_control_attestation_updated`, and they travel in the Compliance API Activity Feed. If the shop's SIEM (security information and event management) integration already pulls the entire feed, it is receiving them now. The exception is an integration with an `activity_types[]` filter that leaves this type out. In that case the type has to be included in the filter:

```bash
--data-urlencode "activity_types[]=org_security_control_attestation_updated"
```

So the developer starts by reading the existing request to `GET /v1/compliance/activities`. After that, two checks remain: passing through unrecognized values and catching activities that become queryable late.